A toy wholesaler's developer, Ben, tests Claude on a photo of marbles spread across a tray. He sends the picture through the Claude API with one line, "How many marbles are in this image?", and the number that comes back does not match his own count. He starts to suspect the photo.

The prompt is the better place to look. With Claude's vision capabilities, simple prompts often lead to poor results, and a bare counting question like Ben's might return an incorrect count. The same prompt engineering techniques used for text apply to images. Ben should write the text block beside the image as carefully as he would write any text-only prompt: give detailed guidelines, lay out analysis steps, and add an example. For the marbles, he can ask Claude to number each one as it identifies it and then verify the total by a second counting method.